`tool_result`, the result that answers one of Claude's tool calls, is assembled by the SDK when an agent uses the beta browser or computer toolset in Python or TypeScript. The material comes from the driver, the developer-supplied code that operates the browser or desktop. For each call that passes the configured checks, the SDK hands the call to the driver, takes what the driver returns and builds the `tool_result` from it.